**Did Anthropic kill the Claude Science desktop app? I want to install it on my new laptop.**

The standalone Claude Science desktop app has closed, so it's no longer the way to use the product. Claude Science itself still exists: it has moved into Claude, and you turn it on there. It is in beta and needs a paid Claude plan, and some Team and Enterprise organizations don't have it yet.

If you were a user of the old desktop app, you can bring what you did there with you. Go to claude.ai/move-claude-science to add your work to Claude.